On Samuel Okoye's laptop, progress updates from his team's Model Context Protocol (MCP) server appear one by one. In production behind nginx, nothing shows for a long while and then all updates arrive in a burst. As the site administrator, he gets the ticket.

The symptom matches proxy buffering: reverse proxies may accumulate messages before passing them on, which adds latency and can break the real-time nature of Server-Sent Events (SSE). For MCP's Streamable HTTP transport, servers SHOULD include this header in the HTTP response when initiating an SSE stream:

```
Content-Type: text/event-stream
X-Accel-Buffering: no
```

`X-Accel-Buffering: no` instructs reverse proxies such as nginx to disable response buffering, so each event reaches the client immediately rather than waiting in a buffer. Samuel asks the developers to set it wherever the server opens an SSE stream.